An "Other" choice for free-text input appears in the picker on its own, so it should never be written in by hand. What Claude does write is a header no longer than 12 characters, a single clear question, and between 2 and 4 options whose `description` states what each trades in cost, quality, time or capability. Multiple selection is switched on only where picking several answers fits, such as enabling features; otherwise `multiSelect: false` holds. The QuickDesign skill in anthropics/claude-plugins-community sets these rules for the `AskUserQuestion` tool.